**Optional attachments and batches of files**

Kofi builds a help-desk connector listed in Claude's Connectors Directory. A new ticket tool should take a screenshot only sometimes, and an expense tool should take several receipts at once. He has been planning separate tools for every combination.

The experimental MCP extension `io.modelcontextprotocol/files` (MCP revision 2026-07-28, breaking changes expected) allows three variations of a file argument, the tool argument that takes a user's file:

- For an optional file, use an `anyOf` of the file object and `{"type": "null"}`.
- For several files, use an array whose `items` is the file object.
- For a digest that the server verifies, add `digest` to the file object's `required`, next to `id`, `mimeType`, and `size`.

In each case `x-mcp-file` stays on the file object itself, not on the array or the `anyOf` wrapper. The `anyOf` belongs inside the argument, since one at the root of `inputSchema` can keep calls from reaching his server.